**A ticket field marked "same as before"**

In the migration ticket for a stock-photo captioning service, the row about how long prompts are kept reads "same as before." The developer moving the service from Amazon Bedrock to Claude Platform on AWS needs to know whether that entry is accurate.

It can't be assumed. Zero Data Retention (ZDR) is opt-in on Claude Platform on AWS, so a migrated workload doesn't start with it. ZDR there follows the first-party Claude API policy and is requested through the Anthropic account representative. Before moving any production workload that depends on retention guarantees, confirm two things: that ZDR is enabled for the organization, and that it applies to the models in use. The second check matters because Covered Models, including Claude Opus 5.6, require 30-day data retention unless the organization qualifies to use them under ZDR.